**All three MCP tunnel artifacts passed cosign. Do I deploy the chart version tag now? We'd also like to host the images ourselves.**

Deploy by the digests that you verified. Three `Verified` lines from cosign mean that those exact `sha256:` digests of the Helm chart, `tunnel-gateway` and `tunnel-client` passed the signature and provenance checks, so those digests are what your Claude Enterprise MCP tunnel install should reference. With Helm, the chart reference carries the version and the digest together, as in `tunnel:<chart-version>@<chart-digest>`.

To use a private registry, copy the verified release into it after verification succeeds. If cosign printed fewer than three `Verified` lines, don't deploy the release, and find the cause of the failure first.